**Telling a session where to run**

Yusuf is building his first ticket-sorting agent. He has written the system prompt and created the agent, and now he needs to give it somewhere to run before he can open a conversation with it.

In Claude Managed Agents, that place is defined by an Environment, the container template that an agent runs in. With the Python SDK, he creates one by name and passes its `id` as `environment_id` when creating a session:

```python
from anthropic import Anthropic

client = Anthropic()
env = client.beta.environments.create(name="ticket-triage-env")

session = client.beta.sessions.create(
    agent=AGENT_ID,
    environment_id=env.id,
)
```

`AGENT_ID` is the `id` returned by `client.beta.agents.create`, and passing it as a plain string selects the agent's latest version. The same environment ID can be passed to many sessions, such as one per ticket. When Yusuf is done experimenting, `client.beta.environments.archive(env.id)` archives it.